Modeling a pro-forma (projected) round or analyzing an exit scenario from within Claude is possible for Carta cap table customers, according to the Claude marketplace listing for the Carta integration. The same customers can retrieve three kinds of data: stakeholder details, 409A valuations and cap table ownership, which is the record of who holds a company's equity. All of this runs through the Carta integration added to Claude.